An infrastructure review at a ski-resort chatbot vendor turns up two attached policies that nobody recognizes: `AnthropicInferenceAccess` and `AnthropicSelfHostedEnvironmentAccess`. The reviewer suspects that a former contractor wrote them by hand.

Both are genuine AWS managed IAM policies, meaning ready-made permission sets that AWS provides. They belong to Claude Platform on AWS, where Anthropic operates Claude and AWS IAM controls access. The complete set has five members:

- `AnthropicInferenceAccess`
- `AnthropicSelfHostedEnvironmentAccess`
- `AnthropicFullAccess`
- `AnthropicLimitedAccess`
- `AnthropicReadOnlyAccess`

One check remains for the reviewer. Every principal that calls the API needs `sts:GetWebIdentityToken` and `sts:TagGetWebIdentityToken`. The last three policies in the list include both actions, as does administrator access. For a role that holds only one of the first two, the reviewer should look at the actions it grants and confirm that both STS permissions are present, because a missing one produces a 403 `permission_error`.